**M365 MCP Server for Claude**

**M365 MCP Server for Claude** is the name under which the Microsoft Entra admin center lists the Anthropic connector app, in **Enterprise applications**. The app governs write actions on the remote Microsoft 365 connector that Anthropic hosts for Claude Desktop on 3P. A write scope is a Microsoft Graph permission such as `Mail.Send`. Once the scope that matches an action is approved for a user on this app, Claude can take that write action for the user through the connector.